**Q: I'm wrapping deployments in our Go service. Which calls create, fetch and modify one, and do I need different result types for each?**

One result type covers all three. In the Anthropic Go SDK (anthropic-sdk-go), the beta methods `New`, `Get` and `Update` on `client.Beta.Deployments` each return `*anthropic.BetaManagedAgentsDeployment` and an error.

- `New(ctx, anthropic.BetaDeploymentNewParams)` creates a deployment with `POST /v1/deployments`.
- `Get(ctx, deploymentID, anthropic.BetaDeploymentGetParams)` fetches one with `GET /v1/deployments/{deployment_id}`.
- `Update(ctx, deploymentID, anthropic.BetaDeploymentUpdateParams)` modifies one with `POST /v1/deployments/{deployment_id}`.

```go
dep, err := client.Beta.Deployments.Get(ctx, deploymentID, anthropic.BetaDeploymentGetParams{})
```

If you mock the HTTP layer in tests, note that `Update` uses POST rather than PUT or PATCH. `New` also uses POST, and the two differ by the deployment ID in the path.